**Creating an API key when signing in from VS Code**

To have an API key created while signing in to Claude Code in VS Code, pick the choice labeled "Anthropic Console (API key)". The distinction dates from December 18, 2026. On that day version 2.1.353 changed the similarly named option so that, on most setups, it no longer produced a key. That option is the plain "Anthropic Console" sign-in.